# Checklist: Reviewing a Federated Claude Code Action Workflow

Claude Code Action can authenticate to the Claude API through Workload Identity Federation, in which the workflow's GitHub OIDC token is exchanged for a short-lived Anthropic token. Four questions are worth asking when reviewing such a workflow.

**Is a static credential still being passed?**
Look in the step's inputs for `anthropic_api_key` and `claude_code_oauth_token`. If either appears alongside the federation inputs, it wins: the static credential takes precedence and federation will not be used. Remove it.

**Can the job obtain an OIDC token?**
The action fetches the GitHub OIDC token only if the workflow grants this permission:

```yaml
permissions:
  id-token: write
```

The default GitHub App authentication path requires this permission too. The example job in the action's setup guide lists it together with `contents: write`, `pull-requests: write` and `issues: write`.

**Does the audience agree with the federation rule?**
The federation rule is the Claude Console object that matches the repository's OIDC claims to a service account. The action asks for its token with audience `https://api.anthropic.com` by default. Either give the rule that value as its expected audience or leave the rule's audience unmatched. Set `anthropic_oidc_audience` only if the rule expects some other audience.

**Does the workflow rely on inline comment classification?**
The `classify_inline_comments` feature currently requires `anthropic_api_key`. Under federation the classification is skipped, and unconfirmed inline comments are posted directly. Supplying the key alongside the federation inputs would switch authentication to the key, because of the precedence described in the first question.